**Q: I came across something called Zoom Canvas on the Claude marketplace. What is it for?**

Zoom Canvas is listed on the Claude marketplace at claude.com/marketplace/plugins/zoom-canvas, under the tagline "Create, organize, and share files effortlessly." According to that listing, connecting Zoom Canvas to Claude lets you create, find, edit and share documents without leaving your conversation. The page carries an "Add to Claude" link and a list of the tools involved, with names such as `canvas_create_file` and `canvas_file_search`. Document work that stays inside the chat is the central claim of the listing, which also mentions data tables, collaborators and sharing permissions.